To run Claude Code on a remote machine with a specific key file, SSH certificate, proxy command, or jump host, define those options in your SSH config as `IdentityFile`, `CertificateFile`, `ProxyCommand`, or `ProxyJump` under a `Host` entry. Typing that entry's name into **SSH host** in Claude Desktop makes the SSH session use them. Kerberos also works once you've enabled it for the machine in that config. Windows users signed in with a Claude account may get Desktop's built-in client, and they need Microsoft's OpenSSH client for jump hosts via `ProxyJump`, certificates, and Kerberos.